**Q: A colleague told me Claude login only works for people inside a Claude org. Most of our audience is individuals. Dealbreaker?**

Your colleague is mistaken for the basic case. With Sign in with Claude (beta), a sign-in that asks only for the account identifier, email address and name doesn't require the user to have a Claude organization. There is one exception: an app that is limited to your organization. So an app that isn't limited that way and requests only those identity details can accept individuals who have no organization. Keep this separate from your own requirement as the developer, which is a Claude Console organization on the first-party Claude API (`api.anthropic.com`).